A solutions engineer named Greta sees a green indicator beside an enterprise option for a publishing client and is about to email that it is up and running. A colleague asks whether anyone has set it up.

The indicator reflects a feature's `status` in `programs.efs.features` on the client's Claude API user profile, the record of an entity the platform serves. That map covers Enterprise Frontier Safeguards features such as `storage` (customer-owned storage):

```json
"features": {
  "storage": {"status": "active"}
}
```

`active` means that Anthropic has approved the entity the profile represents to use the feature, and otherwise the value is `inactive`. `active` does not mean that the feature is set up or switched on, which is a separate step. Greta's email can say "approved". The value needs a retrieved profile, since lists show `efs` as `null`, and beta headers `user-profiles-2026-09-04` and earlier omit `programs`.